**Our provisioning job sets per-workspace caps for the Claude API. How can a Python check read back what one workspace has stored?**

Call the workspace endpoint of the Rate Limits API, `/v1/organizations/workspaces/{workspace_id}/rate_limits`. It returns the overrides configured on that single workspace. In the Python SDK, the workspace ID is the first argument:

```python
import anthropic

client = anthropic.Anthropic()

rate_limits = client.organization.workspaces.rate_limits.list(
    "wrkspc_01JwQvzr7rXLA5AGx3HKfFUJ"
)

for entry in rate_limits:
    for limit in entry.limits:
        print(entry.group.id, limit.type, limit.value)
```

No paging code is needed, because the `for` loop fetches more pages as it goes. The endpoint is part of the Admin API, so it needs Admin API credentials, such as an Admin API key, which the default client reads from `ANTHROPIC_API_KEY`. A key scoped to a single workspace doesn't work.